**Invite script broke after we turned on JIT. I thought only SCIM did that?**

*Our onboarding job for Claude Enterprise has sent invites through the Admin API for months. Same key, same `write:members` scope, and now every create call gets a 400.*

The restriction covers both. Whenever your identity provider provisions users automatically, through JIT or through SCIM, the Admin API answers invite creation with 400. The scope isn't the problem: `write:members` is the right one for invite `POST` requests, and the rejection comes from your organization's provisioning setup. With the identity provider now provisioning users on its own, take the invite step out of the job. Any steps that only read data continue to work, regardless of the single sign-on configuration.